**Spot the fault: four message lists for a Claude tool loop**

Each case uses the Claude API with Claude Sonnet 5.6, a model with preserved thinking that accepts `role: "system"` messages inside `messages`.

**Case 1.** "Plan mode is off. You can edit files." is inserted as a system message right after the assistant turn that calls `run_tests`.
*Fault:* it is too early, and breaking the placement rules gets a 400 error. The order is the `assistant` turn (thinking, then `tool_use` with id `toolu_01`), the `user` message with its `tool_result` ("2 failed, 48 passed"), and only then `{"role": "system", "content": "Plan mode is off. You can edit files."}`.

**Case 2.** The application omits the newest thinking, including that of the turn whose tool call it is now answering.
*Fault:* a turn with an open tool call needs its thinking sent back so that Claude finishes the round with its reasoning.

**Case 3.** `AGENTS.md` changed, so the code overwrote `content` in this pair, which it had written earlier:

```json
[
  {"role": "assistant", "content": [{"type": "tool_use", "id": "toolu_app_agents_md_1", "name": "read_file", "input": {"path": "AGENTS.md"}}]},
  {"role": "user", "content": [{"type": "tool_result", "tool_use_id": "toolu_app_agents_md_1", "content": "The file's text"}]}
]
```

*Fault:* the pair must stay untouched. After the next user message, append another pair under a new `id`. The `read_file` tool must be declared on the first request or added later in a system message, and the application must answer Claude's own calls to it.

**Case 4.** A tool result carried injected instructions, and the code deleted the whole block.
*Fault:* its `tool_use` is now unanswered. Keep the `tool_result`, set its content to a note such as "Removed.", delete the later `thinking` and `redacted_thinking` blocks, then check the tool calls made since and undo what needs undoing.